**Is the Pitch Agent plugin for Claude just a single agent with nothing else bundled in?**

No. The Pitch Agent plugin includes seven components, and the one named pitch-agent is only one of them. The other six are 3-statement-model, audit-xls, comps-analysis, dcf-model, deck-refresh and ib-check-deck. Going by the marketplace listing, four of those six deal with models and spreadsheets: 3-statement-model fills out financial model templates, audit-xls audits spreadsheets, comps-analysis builds comparable company analyses, and dcf-model creates discounted cash flow models. Two work on presentations: deck-refresh updates the numbers in a deck, and ib-check-deck reviews its quality. The pitch-agent component is the end-to-end investment banking pitch agent.